Months ago, Nadia withheld part of a linen service's bill for her guesthouse because some charges looked wrong. Then she forgot about it. She wants to be sure the next disagreement doesn't vanish from view until someone phones demanding the money.

The ap-processor skill in Anthropic's Small Business plugin addresses this in its rules for short pays, where an owner pays only part of a bill, and for disputes. It tells Claude to keep the disputed balance visible in aging, the view of unpaid bills by how long they have been outstanding. The stated purpose is that the balance "does not quietly age into a collections call."

Bills in active dispute are automatically excluded from a proposed payment run, so the aging view matters. The amount Nadia holds back is recorded next to the amount she pays, and the disputed portion stays visible in aging.